**Bare `WebFetch` versus `WebFetch(domain:*)` in Claude Code**

A bare `WebFetch` permission rule is the tool name with no `domain:` part, for example:

```json
"deny": ["WebFetch"]
```

It covers every URL, and so does `WebFetch(domain:*)`, but Claude Code applies the two differently. Only the `domain:` form in your settings also adds its domain to the sandbox's allowed or denied domain list, which concerns the hosts that sandboxed commands can reach. The wildcard form requires Claude Code v2.1.172 or later to match fetches.